Tomás, a product designer, keeps projects, interactive dashboards, and pitch decks in Claude Desktop. His company is moving to the Enterprise Admin Console, and he has started taking screenshots of everything in case it disappears.

Automatic import, which copies earlier work on the device into the organization, covers much of it. On Claude Desktop 5.11492.0 or later it migrates projects with their descriptions, folders, and sidebar pins, and live artifacts (interactive pages) with their earlier versions. Designs and slide decks require Claude Desktop 7.37095.0 or later, and the admin should turn on Design and Slides if users have any. It also brings sessions he imported from a Claude Desktop export or a folder, along with the projects and scheduled tasks of an export he imported with **Import as my own**.